**One hook or permission rule for every Claude Code self-hosted session**

*Sessions start in different directories depending on the runner setup. Where do I put a deny rule so that it applies every time?*

Use `~/.claude/settings.json` on the runner host. In Claude Code self-hosted environments (public beta on Team and Enterprise plans), the runner seeds that file into every session, so a hook or permission rule in it applies whichever directory the session starts in.

Path syntax matters in this file. Write `Read` and `Edit` rule paths as absolute patterns starting with `//`, or as home-relative patterns starting with `~/`. Other patterns anchor at the settings source or the current directory. The runner snapshots host config once at startup, so restart it after editing the file.